**`chat:imagePaste` in Claude Code**

`chat:imagePaste` pastes an image from the clipboard in Claude Code. It is an action of the `Chat` keybinding context, the main chat input area. The default key is Ctrl+V, with Alt+V used on Windows and WSL. On WSL, both Ctrl+V and Alt+V are bound by default.